**Choosing between `stable` and `latest` in Claude Code**

Claude Code has two release channels, named `stable` and `latest`. Someone who wants to move from one channel to the other needs a place to make that choice, and Claude Code 2.1.3 supplied one on January 9, 2026. That version put a toggle for the release channel in the `/config` slash command.

```
/config
```